A frontend developer renders an agent's replies by reading only the first content block of each message. After the team lets Claude write scripts that call their tools, most of each reply goes missing from her screen.

With Programmatic Tool Calling (PTC) on the Claude API, where Claude's code calls tools in the Code Execution environment, one response can mix several block types. In the November 2025 Claude Cookbook example, a Python notebook, one message from `claude-sonnet-4-6` had six blocks. Block 1 was a Code Execution Result from the previous script, with exit 0 and its stdout. Block 2 was text saying that Claude would check for custom budget exceptions. Block 3 was a Server Tool Use block containing new code. Blocks 4 to 6 were `get_custom_budget` Tool Use blocks called by that code. Her renderer needs to go through all blocks and handle each type.